**Q: The AWS Startups Solution Architecture plugin has "startups" in its name. What counts as a startup for it? Headcount, company age, something else?**

The plugin's Claude marketplace listing defines the word by technical constraints, and it names three of them. First, there is no dedicated platform or security team. Second, the cost ceiling "is someone's runway." Third, the deadline "is a funding milestone." In the listing's own phrasing, "Startup here means the technical constraints are startup constraints." The same conditions appear in the individual skill descriptions: multi-tenant-isolation assumes a team with no dedicated security engineer, and self-hosted-llm-serving assumes every GPU replica is paid for from a fixed cost ceiling.